An online furniture store uses Claude in two places within one Node.js process: a shopper chat and a nightly job that tags thousands of product descriptions. The tagging job floods the trace viewer, and a developer has been filtering its records out by hand every morning.

The Anthropic TypeScript SDK lets a single client opt out of OpenTelemetry, the tracing standard behind those records. Passing `false` as the `openTelemetry` constructor option turns it off for that client. Because the option belongs to the client, the store can keep two clients, one for each workload:

```typescript
import Anthropic from "@anthropic-ai/sdk";

// Traced through the globally registered tracer provider.
const client = new Anthropic();

// OpenTelemetry off.
const quietClient = new Anthropic({ openTelemetry: false });
```

The shopper chat keeps calling `client`, and the nightly job switches to `quietClient`. The global tracer provider registration stays as it was for the rest of the application.